# Code review checklist for a Zoom Meeting SDK bot on Windows

These checks follow the requirements and examples of the zoom-meeting-sdk-windows skill in the partner-built Zoom plugin, for a C++ bot that joins without login and captures raw video.

**Are the join parameters complete?** A join without login sets `joinParam.userType = SDK_UT_WITHOUT_LOGIN` and takes a reference with `JoinParam4WithoutLogin& params = joinParam.param.withoutloginuserJoin`. The skill's example then fills five fields: `meetingNumber` from a `UINT64`, `userName` with a wide string such as `L"Bot User"`, `psw` with `password.c_str()`, and the flags `isVideoOff` and `isAudioOff`.

**Does the meeting listener implement every pure virtual method?** A class deriving from `IMeetingServiceEvent` needs all 9, according to the skill:

1. `onMeetingStatusChanged`
2. `onMeetingStatisticsWarningNotification`
3. `onMeetingParameterNotification`
4. `onSuspendParticipantsActivities`
5. `onAICompanionActiveChangeNotice`
6. `onMeetingTopicChanged`
7. `onMeetingFullToWatchLiveStream`
8. `onUserNetworkStatusChanged`
9. `onAppSignalPanelUpdated`, wrapped in `#if defined(WIN32)`

**Are the raw video headers included?** The skill's capture code uses these three, and flags the third as required for `YUVRawDataI420`, the type that holds a video frame:

```cpp
#include <rawdata/zoom_rawdata_api.h>
#include <rawdata/rawdata_renderer_interface.h>
#include <zoom_sdk_raw_data_def.h>  // REQUIRED for YUVRawDataI420
```

**Does raw recording start before the video subscription?** The skill states that raw recording must come first. Look for an `IMeetingRecordingController*` obtained from `meetingService->GetMeetingRecordingController()`, where `meetingService` is the `IMeetingService*` used to join. The code should test that `CanStartRawRecording()` returns `SDKERR_SUCCESS` and only then call `StartRawRecording()`. In the skill's example, a 500 millisecond wait follows so that recording can initialize before the renderer is created.